A supply planner at a furniture maker understands most of his warehouse consolidation project, except for one part. However many times he rereads the written plan, he can't see how the delivery stages depend on each other. His whiteboard sketches have turned into a tangle of arrows.

Claude, Anthropic's AI assistant, can be used to create visualizations that help a person work through the parts of a project that aren't clicking. The planner can chat with Claude, explain the stages that confuse him, and ask for a visualization of them. He then has something to look at and reason from as he works through the difficult part. Claude 101, a course on Claude Academy, names this as one way to collaborate with Claude on a work project.